**Redeploy rules for the Modal demo**

The Modal demo in the `anthropics/claude-quickstarts` repository needs a redeploy whenever either of its Python files, `modal_sandbox_webhook.py` or `sandbox_runner.py`, is edited. A change to the Modal secret alone does not call for one, because secrets are read when a container starts. For a clean slate while iterating, stop the app before redeploying:

```sh
modal app stop self-hosted-sandboxes
```